**Q: Zoom Video SDK, Windows: does `setExternalAudioSource` tell me if it failed?**

Yes. `IZoomVideoSDKAudioHelper::setExternalAudioSource()` sets a virtual mic (an object that supplies custom audio as a microphone) as the audio source, and it returns a `ZoomVideoSDKErrors` value. The Zoom plugin's "Send Raw Audio" example, kept in anthropics/knowledge-work-plugins, compares the result against `ZoomVideoSDKErrors_Success`:

```cpp
ZoomVideoSDKErrors err = audioHelper->setExternalAudioSource(virtualMic);
if (err != ZoomVideoSDKErrors_Success) {
    std::cout << "setExternalAudioSource failed: " << err << std::endl;
    return;
}

audioHelper->startAudio();
```

When the value is anything other than success, the example prints the error and returns early, so `startAudio()` is never reached and audio is not started.